**Q: I run several Claude Code sessions in git worktrees. My `.claude/settings.local.json` has `Edit(/src/**)`. Does that point at the main checkout's `src/`, since the file is stored there?**

It points at the worktree's own `src/`. Rules in Claude Code's local settings anchor at the session's primary working directory, not at the repository root where Claude Code stores `.claude/settings.local.json`.

For a session started at the repository root, those two directories are the same, so the distinction never shows. In a worktree session they differ, and the shared `Edit(/src/**)` rule matches the `src/` directory of that worktree. One rule therefore serves each of your worktree sessions, resolving to a different location in each.